Suppose you edit a skill's `SKILL.md`, push the commit to GitHub, and find that a running Claude Managed Agents session has not picked up the change. That is expected in the Managed Agents beta, and the fix is to start a fresh session that mounts the repository. The reason is that the repository skill scan happens once, at session start, and mid-session commits arrive too late for it.